The request that rebuilds a legal-intake chatbot's notes comes back almost instantly, and its developer wonders why nothing has changed yet. The call created a dream, the Claude Managed Agents job (research preview, Claude API) that reads a memory store plus past session transcripts and writes a reorganized store. Dreams are asynchronous, so the create response only says `pending`. The work itself typically needs minutes to a few hours, and the number of input transcripts drives that duration. Progress is tracked by retrieving the dream by its ID until the status leaves `pending` and `running`. In Python, where `dream` is the object returned at creation:

```python
import time

while dream.status in ("pending", "running"):
    time.sleep(10)
    dream = client.beta.dreams.retrieve(dream.id)
    print(f"status={dream.status} input_tokens={dream.usage.input_tokens}")
```

Dream endpoints need the `dreaming-2026-04-21` beta header, which the SDK adds.